A genealogy site pays close attention to how often its family-history chat gets answered by a substitute model. The weekly figure looks too low, and it drops most in long conversations. The script only counts handover markers in the reply content.

With server-side fallback on the Claude API (beta, header `server-side-fallback-2026-07-01`), the reliable signal is an entry of type `fallback_message` in `usage.iterations`. Once a fallback model has answered, sticky routing sends later requests in that conversation that set `fallbacks` straight to it. Those turns contain no `fallback` block and no entry for the requested model, but they do have the `fallback_message` entry. When the requested model answers, that entry is absent.

In Python, on the parsed JSON response:

```python
iterations = response["usage"].get("iterations", [])
fell_back = any(i["type"] == "fallback_message" for i in iterations)
```